The administrator at a kitchen appliance maker is rolling out a Claude-based shopping helper that can look things up online. He wants it to draw on the company's chosen sites and stay off rival brands' pages.

Web search on the Anthropic API, announced May 7, 2025, offers organizations three admin settings. Domain allow lists specify which domains Claude can search and retrieve information from, so results come only from approved sources. Domain block lists prevent Claude from accessing certain domains that may contain sensitive, competitive, or inappropriate content for the organization. Organization-level management lets administrators allow or prohibit web search use at the organization level.

An allow list addresses his wish for chosen sites, and a block list addresses the rival pages. If he wanted no searching at all, organization-level management would let him prohibit it.